**`repository_not_available` after a GitHub organization rename**

`repository_not_available` is what the Claude Tag API (beta, for Claude Enterprise organizations only) returns when a Bundle repository update contains the former `owner/*` entry of a GitHub organization that was renamed. An `owner/*` entry names every repository that the GitHub App reaches in that organization. The error differs from the one for a single renamed repository, which is `repository_renamed`. The API can accept the former entry when another connected GitHub organization took the name, and it then grants access to that organization.